Priya leads a small backend team. Her developers give their coding assistant one-line requests such as "build us a login service", and she wants a model of what a thorough request looks like.

Anthropic's guide "Scaling agentic coding across your organization" has one in its appendix (Chapter 08), labelled a "well-structured prompt example". It is a sample prompt for Claude Code that opens with this task:

```
claude-code --task "Build a complete REST API for user management with authentication, validation, and comprehensive testing"
```

That line is only the start. After the tech stack and the expected endpoints, the prompt sets out the data model, security, validation, error handling, response formats, testing, additional features, project structure, deliverables, performance considerations and development standards. Priya can hand her team those headings as a checklist, so that each decision is written into the request rather than left unstated.